# Postmortem: an idle timeout that cut off streamed JSON

**Summary.** A travel site streamed itineraries from `claude-opus-5-6` on the Claude API. It used JSON outputs, the structured outputs feature that makes Claude's response follow a schema sent in `output_config.format`. Some requests were dropped partway through.

**Cause.** The HTTP client closed any connection that stayed silent for 20 seconds. When a structured output stream pauses for a long time, the API sends `ping` events, and as much as 30 seconds can pass between two of them. The client was closing connections inside a normal gap.

**Why the team misread the symptoms.** Engineers had watched the long `description` string appear word by word and assumed that every value would behave that way. A long string usually does trickle in, but only after its first 200 bytes, and on Amazon Bedrock or Claude Models on Google Cloud (Google managed) any long string can land whole. Other values can land whole too:

- The `stops` list, because a list of strings or numbers can arrive all at once.
- The `travel_mode` string, because it had an `enum`. Strings that carry `const`, `format`, or `pattern` can also come in one piece.

**Second defect.** The client parsed whatever it had received when the stream ended. A refusal or the token limit can end a response early, so that text was not always safe to use.

**Fixes.**

1. The idle timeout was raised above 30 seconds.
2. The client now reads the stop reason from the `message_delta` event and uses the output only after that check.
3. The page renderer accepts a whole value as readily as a fragment, since the size of streamed pieces might change.